**Is `generate_tool_call_response()` safe to call on every message? I thought it just previewed the result.**

It actually executes the tool calls. In the beta tool runner of the Claude Python SDK, `generate_tool_call_response()` (named `generateToolResponse()` in TypeScript) runs them even when the turn ended with `schema_enforcement_failed`. Models later than Claude 5.5 can return that stop reason when output doesn't match your schema. Call the method only when the stop reason is `tool_use`:

```python
for message in runner:
    if message.stop_reason != "tool_use":
        continue
    tool_response = runner.generate_tool_call_response()
```

Apply the same guard when you execute a tool call directly in your own code: confirm that the stop reason is `tool_use` first.